On the morning a stadium tour went on sale, a ticketing site's help bot logged a wave of 429 and 529 errors from the Claude API. The developer had set `fallbacks` so that another model could step in, and was surprised that none of those requests reached it.

That is expected. Fallback, the retry of a request on another model, is triggered only when a safety classifier declines, which appears as a 200 response with `stop_reason: "refusal"`. Error responses never trigger it: not a 429, 529, or 500 for a rate limit, overload, or server error, and not a 400 from input or copyright validation. The bot needs its own handling for those statuses.

One limit applies even to classifier refusals. Server-side fallback doesn't retry a refusal that falls in an excluded category, so the bot must still be ready to receive `stop_reason: "refusal"` itself.